**Decision Guide: Does TreppMCP Fit Your Work?**

TreppMCP is Trepp's connector for AI workflows in commercial real estate and structured finance. Four questions help a team judge whether it fits.

**Does the coverage match your subject?** The connector's data layer spans commercial properties, loans, CMBS (commercial mortgage-backed securities) deals and bonds. Work in those four areas falls within its stated scope.

**Do you look up single assets, screen groups, or both?** Both are supported. A property can be resolved from its address. A population can be screened on five criteria: geography, property type, performance, vintage or deal structure.

**How much does the origin of a figure matter?** Trepp says that it independently sources and maintains the datasets behind the connector. It claims that an AI using TreppMCP answers with sourced, institutional-grade facts and reasoning grounded in those datasets, rather than with approximations. Trepp also describes the intelligence as spanning four decades.

**Will the workflow need to last?** Trepp states that it is continuously extending the connector across all three of its layers, which are data, knowledge and analytics. New tools plug into the same framework, and Trepp says workflows built today carry forward as coverage deepens.

A team whose answers point toward TreppMCP but that is not a Trepp client can request access at https://www.trepp.com/request-more-info-on-treppmcp-claude.